A Claude Platform customer may find old versions and some objects still in their Amazon S3 bucket beyond the point of normal deletion. Under the Enterprise Frontier Safeguards beta, Anthropic removes an object of Sealed Safety Data (encrypted prompts, responses, and model reasoning) when all its contents have passed the retention period, which is up to 28 days from the request. The longer stay of old versions and some objects is a known exception in Amazon S3 customer-owned storage.